**Timing agenda items in a Zoom meeting**

Warning participants when an agenda item has used up its minutes requires tracking each item's progress. Items start out as `'pending'`, turn `'active'` when timed and become `'completed'` on moving to the next:

```javascript
setAgenda(items) {
  // items: [{ title: 'Intro', duration: 5 }, ...]
  this.agenda = items.map(item => ({
    ...item,
    elapsed: 0,
    status: 'pending'
  }));
  this.broadcastState();
}
```

A once-per-second tick broadcasts state and calls `alertTimeUp()` when elapsed minutes reach `duration`. Only `getMeetingContext` and `shareApp` are configured as capabilities. This is the `MeetingTimer` sample in the In-Meeting Apps guide, part of the Zoom plugin in Anthropic's `knowledge-work-plugins` repository.